# Troubleshooting: a Claude Code plugin never asked for its settings

**Symptom.** You installed a Claude Code plugin whose manifest declares `userConfig` options (values the plugin needs from you, such as a URL or token), but no prompt appeared or some options are still empty.

**Cause 1: you installed from the shell.** The `claude plugin install` command does not prompt for `userConfig` values under any circumstances. If options are left unset, it prints a `userConfig options not yet set` line. Supply each value at install time as `--config KEY=VALUE`, or pipe a JSON object to `claude plugin configure --values-stdin` after the install.

**Cause 2: nothing met the install-time trigger.** Installing in a session with `/plugin` or `/plugin install` opens the configuration dialog only when some option is marked `required`, lacks a `default` value, and has not been set. A plugin whose options are all optional, or all have defaults, doesn't meet that condition. Enabling a plugin from the **Installed** tab in `/plugin` uses a broader rule: the dialog opens if any option at all is unset.

**Cause 3: you installed from VS Code.** After an install from the plugins dialog of the Claude Code VS Code extension, a form asks for the unset options that are `required` and have no `default`. An optional setting falls outside what that form requests.

**Fix from inside a session.** Open the configuration dialog yourself, which works at any time:

```
/plugin configure <plugin>@<marketplace>
```

Replace the placeholders with the plugin's name and the marketplace it came from.